Eksplane is a plugin listed in the Claude marketplace under the description "Eksplane for AWS". It provides skills for working with the Eksplane AWS/EKS platform. With them, a user can try the whole platform without an AWS account and practise on it, set the platform up, add environments, onboard applications, deploy, and review plans.